A warehouse app lets an agent ask the company's backend for stock levels. The developer has the number ready, but he is unsure how to say which request it answers. His first draft generates a random reference and sends the count as a bare string.

Claude Managed Agents already supplies the reference. When the agent calls a custom tool (a function the client runs), the session emits an `agent.custom_tool_use` event whose `id` looks like `sevt_abc123`. The reply is a `user.custom_tool_result` event, and its `custom_tool_use_id` field takes that `event.id`. The `content` field is a list of content blocks, so text goes inside a `{"type": "text", "text": ...}` block. In the Python SDK, under the `beta` namespace:

```python
client.beta.sessions.events.send(
    session_id=session.id,
    events=[{
        "type": "user.custom_tool_result",
        "custom_tool_use_id": event.id,
        "content": [{"type": "text", "text": "37 units in stock."}],
    }],
)
```